The Anthropic account team has confirmed that Anthropic no longer uses a farm-equipment marketplace's Google Cloud bucket. The developer now wants Anthropic's permissions removed and everything else left standing.

For customer-owned storage under Enterprise Frontier Safeguards (EFS, in beta), run `terraform destroy` against only Anthropic's five grants, passing the values from your last apply:

```bash
terraform destroy \
  -target=google_storage_bucket_iam_member.object \
  -target=google_storage_bucket_iam_member.list \
  -target=google_storage_bucket_iam_member.bucket \
  -target=google_storage_bucket_iam_member.review_object \
  -target=google_storage_bucket_iam_member.review_bucket \
  -var "project_id=acme-claude-storage" \
  -var "project_number=123456789012" \
  -var "organization_id=8a3f2c1e-5b7d-4e9a-a1c6-2f4e8d0b7c35" \
  -var "bucket_name=acme-claude-retention" \
  -var "region=us-east5"
```

Read the plan before approving it. It must add nothing, change nothing, and destroy only `google_storage_bucket_iam_member` resources. Stop any pipeline that applies the setup file beforehand, since a `terraform apply` creates the grants again. Keep the setup file with its state too: without it, Terraform plans to destroy everything still in the state.